**Environment, agent definition, test session: the ends of a migration**

An environment and an agent definition open a migration to Claude Managed Agents (beta). The environment provides the networking and runtimes the agent needs, and the agent definition receives your ported system prompt and tool selection. A test session closes the migration, and it runs before production traffic is pointed at the new flow. Creating an environment in Python looks like this:

```python
from anthropic import Anthropic

client = Anthropic()

environment = client.beta.environments.create(
    name="weather-env",
    config={
        "type": "cloud",
        "networking": {"type": "limited", "allow_package_managers": True},
    },
)
```